**Why an MCP tunnel proxy misses a replaced certificate**

Swapping a file in with `mv` or `install` goes unnoticed by a proxy that is already running. For a Claude Enterprise MCP tunnel on several Docker Compose hosts, the remedy is to create both containers again. That step ends the routine that follows a renewal or a new certificate authority, performed host by host on the hosts added later. Before it, set mode `0600` and owner `65532` and remove transfer copies of the two files fetched from the first host set up: `data/tls.crt` and `data/tls.key`.